**`CLAUDE_CODE_DISABLE_ALTERNATE_SCREEN=1` in Claude Code's interface error message**

`CLAUDE_CODE_DISABLE_ALTERNATE_SCREEN=1` forces Claude Code to use the classic renderer any time. Claude Code mentions it in the second sentence of its unrecoverable interface error message:

```text
Claude Code exited after an unrecoverable interface error (<error>). It happened while the fullscreen renderer was starting, so the next launch will use the classic renderer (CLAUDE_CODE_DISABLE_ALTERNATE_SCREEN=1 forces that any time).
```

That second sentence is printed only if the error struck while the fullscreen renderer was starting. Despite its wording, what the next launch really does depends on how you turned fullscreen on.